**An old plugin name that leads nowhere**

When a Claude Code marketplace maps a former plugin name to a new one, the new value has to resolve. Pointing at a name that is neither a listed plugin nor another renamed key breaks the chain, and `null` is the only other permitted value. `claude plugin validate` has two Errors for this:

```text
chain does not resolve (<reason>) — target must be a name in plugins[], a key in renames, or null
target "x" is not a valid plugin name (PluginIdSchema)
```

Both refer to the `renames` map in `marketplace.json`.